**Customer access token: identity, reach and workspace**

A customer's own OAuth access token in Linked billing (Claude Platform, beta) has three properties. A request made with it counts as the app's operator service account. It can bill only that customer. It runs in the app's default workspace, which is in your organization. The token is one of two ways to bill; in the other, the operator service account authenticates with its own credential and names the customer's user profile.